An outcome, in Claude Managed Agents (beta), is a loop in which the agent's work is graded against a rubric and iterated on. Three pieces make it up. The client defines the outcome by sending a `user.define_outcome` event to the session. A grader evaluates the work. Events whose names match `span.outcome_evaluation_*` report that evaluation back, so the client can follow the grading through the session's events.